The Claude Startups program page, which describes Anthropic's program for early-stage founders building on Claude, says that a startup may be eligible to receive up to $100K in additional API credits. The startup claims these credits through its VC, meaning its venture capital investor. The wording is "may be eligible," so the credits are a possibility and not a guarantee, and $100K is the upper limit.